**Q: I assumed the system-design skill in Anthropic's Engineering plugin only applies if I literally say "system design". Is that how it works?**

No, its triggers are broader. The skill's description, in engineering/skills/system-design/SKILL.md of the anthropics/knowledge-work-plugins repository, lists four phrases: "design a system for", "how should we architect", "system design for" and "what's the right architecture for". Only one of those contains the words "system design".

The description also covers needs as well as phrases. The skill is meant to apply when the user needs help with API design, data modeling or service boundaries. A request about where one service should end and another begin falls within that scope, even though it uses none of the four listed phrases.